Keeping Anthropic's Linux desktop app current is part of the regular system package updates on Ubuntu and Debian. The condition is that the app was installed from Anthropic's apt repository, using:

```
sudo apt install claude-desktop
```

From then on, updates arrive with the rest of the system's packages. This applies to the Claude Desktop Linux beta announced on June 30, 2026.